`ga4-bigquery-reconciliation` belongs to Google Analytics Skills – Automations.app, a plugin in the Claude marketplace. The skill works in two steps. First it plans aggregate queries against the BigQuery export of Google Analytics 4 (GA4). It then reconciles the export metrics with the GA4 interface or with the Data API. The skill is for read-only comparison and is not to be used for changing the export configuration.